The cowork-plugin-customizer skill's search-strategies reference, in Anthropic's knowledge-work-plugins repository, includes a fallback for when no knowledge MCPs are configured. Knowledge MCPs are the MCP connections that its queries for organizational context are written for. Without any, the reference tells Claude to skip automatic discovery and go directly to AskUserQuestion, which puts questions to the user, for all categories.